**Q: My Claude Code link shows up in our GitHub README as ordinary words with nothing to click. I've checked the Markdown brackets three times. What did I get wrong?**

Your syntax may be fine. Some Markdown renderers allow only `http` and `https` links and strip every other URL scheme, and a Claude Code deep link uses the custom `claude-cli://` scheme. GitHub is one of those renderers, in READMEs, issues, pull requests, and wikis.

So this Markdown:

```markdown
[label](claude-cli://...)
```

renders on GitHub as just `label`. No link is created, and the URL is removed from the rendered text. A deep link is clickable only on a platform that allows custom URL schemes. On GitHub, show the URL in a code block instead.